Prioritized Support routing is a permission that exists only on the Claude Enterprise plan; the Team plan does not include it. Within an Enterprise organization, two of the four built-in roles receive it: Owner and Primary Owner. Members who hold the User role or the Admin role do not get Prioritized Support routing.